Tessera AI's agents, according to the company's Claude Marketplace listing, work in two stages. They first map the code, configuration and data across a company's whole estate, and then plan and execute the migration work, which Tessera says usually takes large teams years. Tessera claims the result is shorter modernization timelines for IT leaders, with less risk to core operations.